Nadia has taken over a customer from a colleague at a home renovation firm. The history in GoHighLevel stretches across texts, emails, chat and phone calls, and she has a meeting with the customer in an hour.

The `summarize-conversation` skill of MakeBox's Conversations & SMS for GoHighLevel plugin is meant for catching up on a message thread. It summarizes a whole GoHighLevel conversation with a customer across SMS, email, chat and calls. The summary covers three things: what the customer wants, what was promised, and what is still open. Those are the points Nadia needs before the meeting. She can ask Claude to catch her up on that customer's thread and read the summary instead of working through each channel by hand.